`/mcp enable` and `/mcp disable` behave differently in the terminal as of Claude Code 2.1.335 when no server name is given: they open the MCP screen. To change every server, the user types `all`.

```
/mcp enable all
/mcp disable all
```

The first line enables every MCP server and the second disables every one.